**Does setting `scope` on a Claude Tag JWT credential guarantee a restricted access token?**

*I set a read-only scope on my `oauth2_jwt_bearer` credential, so I assumed the token Claude uses can't write anything. Is that right?*

Not necessarily. In the Claude Tag API (beta, Claude Enterprise organizations only), an `oauth2_jwt_bearer` credential signs a JSON Web Token (JWT) and exchanges it for an access token. The optional `scope` field becomes the JWT's `scope` claim, and that claim is the only place where Claude Tag sends it. The outcome depends on the service. If the service doesn't read the scope from the JWT, the access token that it returns can carry more access than you asked for, or less. Check whether your service honors a `scope` claim in the JWT before relying on it.